Mend AppSec MCP gives security teams a direct way to query data held in the Mend.io platform. The queries go through Claude, so a team does not have to dig through dashboards or build reports manually to get its answers. The listing appears in the Claude marketplace, and AppSec in its name stands for application security.